**Shipping several Claude extensions as one unit**

A developer might have a skill that files expense reports, an MCP (Model Context Protocol) connector to a finance system, and a command that summarizes the month, and want users to get all three at once. Placing them in one folder, with a manifest at `.claude-plugin/plugin.json` and the component directories alongside, makes that possible. Agents can be bundled too, and no particular mix of component types is required. This packaged folder is called a Claude plugin.